**Planning first and running several Claude Code sessions at once**

Two habits of the Claude Code team are planning before building and working in parallel. For planning, the tools they point to are the Shift+Tab shortcut, the `/effort max` command and `claude --name`. For splitting work across simultaneous sessions or isolated subagents, the names to know are the `isolation: worktree` setting, the `/batch` command and the CLI invocation `claude --worktree`.